A mobile developer named Tomasz has two sets of notes to commit. One explains how the app is organized. The other says which problems his team wants raised on pull requests, how serious each one is, and which to ignore. He is tempted to paste both into a single file.

Claude Code has a separate place for each. `CLAUDE.md` holds project instructions, and Claude Code reads it for every task, reviews included, so the architecture notes go there. `REVIEW.md` is for reviews alone: it tells Code Review, Claude Code's pull request reviewer, what to flag, at what severity, and what to skip. His second set of notes goes into that file at the repository root. When he edits `REVIEW.md` later, he keeps only lines that change review behavior and moves any general project context back to `CLAUDE.md`.